**Am I right that the Chess Analysis plugin for Claude just lists my mistakes, with nothing I could take away and study on paper?**

No, it does more than list them. According to its Claude marketplace listing, the Chess Analysis plugin explains the blunders in a finished chess game and also explains the stronger moves. On top of those explanations, the listing says you get a page to print, and that page contains boards and a chart. The review draws on Stockfish, the chess engine that Claude has check every move of the game you paste, so you end up with both the commentary and a printable record of the game review.